An advisor signed a young surgeon last month and hasn't built her a financial plan yet. He expects the planning part of his meeting prep to look broken, or to show a 0% chance of success.

The `/pre-meeting` skill in Anthropic's Claude for Financial Advisors plugin treats "no plan on file" as a normal, informative answer from a working connector to the planning platform (MoneyGuide, for example). Net worth still comes back and still goes in the prep document. Probability of success and goals are marked not applicable for this household rather than left blank.

The skill forbids three other treatments of an absent probability of success. It is never rendered as zero, never dropped silently and never marked pending. A "pending" label would send the advisor chasing a connector problem when the connector has already given its honest answer.